Engineers at a chip design firm log in to build servers from Windows with Kerberos, and their terminals connect without trouble. Their administrator, Dmitri, wants remote coding sessions in the company's third-party (3P) deployment of Claude Desktop to connect the same way.

Claude Desktop v1.52386.0 (2026-09-10) added `sshTransport` (beta), a 3P setting that chooses the SSH engine that carries Code sessions. Dmitri sets it to `system-openssh`, which runs the OpenSSH `ssh` program on the device, so connections can use the organization's own SSH setup, such as Kerberos sign-in, including on Windows. The value `builtin` uses the app's built-in SSH library instead. Leaving the setting unset, or choosing `auto`, keeps the build's default. That default has moved: v2.110.0 (2026-09-15) made the device's OpenSSH program the default on macOS and Linux.